For documents, one accounting plugin for Claude provides both a query tool and a download tool: `documents_query` and `documents_download`. Entities, activity, tasks and reports are covered by `entities_query`, `activity_query`, `tasks_query` and `reports_query`, while `context_browse` and `context_resolve` are its pair of context tools. These eight tools are part of the Kick plugin, which links Claude to the Kick accounting ledger.